**"A shared skill called /on-brand": naming the output**

The phrase "a shared skill called /on-brand" names the output you want when prompting Claude in Claude Cowork to work from your brand docs. It asks for a skill, which is a reusable command. A request for "brand guidelines" would instead get a one-time answer. Stating the kind of output and its name is the difference between those two results.